**Runbook: cutting off a credential in a Claude Tag Bundle**

When a credential in a Claude Tag Bundle must stop granting access, the Claude Tag API (beta, Claude Enterprise organizations only) offers an update or a delete. The two are treated very differently when the Bundle or the organization is restricted.

Credentials are part of a Bundle's contents, along with instructions, repositories, plugins, and domain entries. Some Bundles' contents can be changed only in claude.ai, so check both cases here before you choose.

**The Bundle has an unsupported attachment.** Examples are an attachment to a project or to an Enterprise Grid as a whole. Deleting the Bundle's credentials works. Every other content change, including a credential update, returns `400` with `bundle_attachment_not_supported`.

**The organization has restricted changes.** An update to a credential or domain entry is handled as a request that adds, even when it narrows or blocks access. For an organization approved for a customer-managed encryption key (CMEK), or one whose setup doesn't let Anthropic rule out such a key, that means `400` `cmek_not_ruled_out`. An organization that already uses CMEK gets `403` `compliance_configuration_restricted`, `400` `cmek_operation_unsupported`, or `400` `cmek_not_ruled_out`.

Deleting a credential or domain entry isn't prevented by those restrictions. An organization that uses CMEK can nevertheless get a `403` on the delete, and it can get a `403` with no `error_code` on any request, reads included.

If the cleanup also replaces the Bundle's repositories or plugins, keep that replacement free of new entries. A restricted organization's request that both adds and removes is refused whole. Remember as well that such an organization might be unable to add a deleted credential back.